**Prompt review: three requests to Claude for PowerPoint**

A colleague drafted three prompts for refining a fintech deck in Claude for PowerPoint. Each has a suggested revision.

**Draft 1:** "Add a slide about AI."

*Comment:* Say that the slide should bring together the AI ideas already in the deck, and add a sentence telling Claude to ask questions as needed. That sentence makes Claude think before building: it reads the existing content, works out what is missing, and asks clarifying questions, such as which companies to feature or how technical the slide should be. The slide is generated after you reply and reflects your answers.

**Draft 2:** "The regulatory slide is too dense."

*Comment:* Only the compliance and data governance section needs trimming, so select that section first. Claude knows which slide and object are selected. Then write: "Simplify this section. It currently lists DORA, GDPR, the RegTech market figure, and regulatory sandboxes. Condense it into one line that captures the key point." Claude modifies only the selected content, and the slide's other three sections stay as they are.

**Draft 3:** "Fix the regional chart."

*Comment:* State the problem and the takeaway. Explain that the bar chart is trying to show both market share and growth rate, ask for a replacement visualization that makes both dimensions clear, and say that the audience should immediately see which regions are large today versus which are growing fastest. Given that description, Claude swapped the bar chart for a clustered horizontal bar chart that was proportionally scaled, native, and editable.